**Q: My draft has a step that says "Run the script." Everyone on the team knows which script. That's detailed enough for the `/runbook` skill's standards, right?**

It isn't, and that exact wording is the skill's example of what to avoid. The first tip in the runbook skill of Anthropic's Operations plugin is "Be painfully specific". It says that "Run the script" is not a step, and it offers this as one that is: "Run `python sync.py --prod --dry-run` from the ops server". The better version gives the full command with its flags and names the machine to run it from. The template supports the same standard, since each Procedure step asks for the exact command, action or instruction.